**Platform team policy: shared federation issuers for the Claude API**

Several teams here authenticate to the Claude API with Workload Identity Federation, presenting JWTs from an identity provider in exchange for short-lived Anthropic tokens. A federation issuer (`fdis_...`) registers one provider with our organization, and many federation rules can sit on the same issuer. Three policies follow.

**Start from the provider guide.** Anthropic has guides for SPIFFE, Okta, Microsoft Entra ID, Kubernetes, Idira Secure Workload Access, Google Cloud, GitHub Actions and AWS. Each explains the platform's source for the JWT, the shape of its claims, and the issuer and rule configuration to register. A request for a new issuer or rule should name the guide it follows.

**Treat `check_jti` as shared.** This issuer setting supplies replay protection: by default, an identity token with a `jti` claim is good for one exchange only. Switching it off removes that protection for all rules on the issuer, so one team's workaround would affect every other team using it. We consider disabling it only as a last resort, when a token source cannot rotate often enough.

**Declare anything that outranks federation.** Injecting the federation environment variables does not guarantee that the Anthropic SDK uses them. They are the fourth of five credential tiers, and the first source to yield a credential wins. Above them, in order, are constructor arguments, then `ANTHROPIC_API_KEY` or `ANTHROPIC_AUTH_TOKEN`, then an explicitly set `ANTHROPIC_PROFILE`. Only the implicit active profile ranks lower. A team onboarding a workload lists any of those three higher sources present in its code or environment.